The Business Description on the Equity Research Tear Sheet is 2-3 tight sentences, according to the S&P Global tear-sheet skill in anthropics/financial-services. The skill tells Claude to rewrite the description in its own words for an analyst audience and not to paste the CIQ (S&P Capital IQ) company summary verbatim. The CIQ summary serves as an input, and the output is meant to be concise and oriented toward the investment thesis.